**Choosing a frame size for raw Zoom video on Windows**

Five frame sizes are available for raw video in the Zoom Meeting SDK for Windows, according to the Zoom plugin in Anthropic's knowledge-work-plugins repository. For 1920x1080, the constant is `ZoomSDKResolution_1080P`, and for 1280x720 it is `ZoomSDKResolution_720P`. The smaller sizes are 640x360 (`ZoomSDKResolution_360P`), 320x180 (`ZoomSDKResolution_180P`) and 160x90 (`ZoomSDKResolution_90P`). A developer who wants 640x360 frames passes the matching constant to the method that applies it, `setRawDataResolution`:

```cpp
videoHelper->setRawDataResolution(ZoomSDKResolution_360P);   // 640x360
```